The MCP connector, announced by Anthropic on May 22, 2025, moved the work of talking to Model Context Protocol (MCP) servers into the Anthropic API. With it, the API automatically handles connection management, tool discovery and error handling. Previously, connecting Claude to MCP servers required developers to build their own client harness to handle the MCP connections.